The view-pdf skill, part of the pdf-viewer plugin in anthropics/knowledge-work-plugins, works through three tools:

```
list_pdfs
display_pdf
interact
```

`list_pdfs` takes no arguments and lists the available local PDFs and the allowed local directories. `display_pdf` opens a PDF in the interactive viewer. `interact` carries out all follow-up actions once `display_pdf` has opened the document.